Reviewing a pull request to `anthropics/anthropic-sdk-csharp`, a maintainer finds that the author defined a brand-new error class, discarded the error that caused it, and wrote a switch that turns HTTP status codes into exceptions. She needs to explain what should change.

The Anthropic C# SDK's CLAUDE.md gives three rules for new code. It reuses the existing exception types, such as `AnthropicInvalidDataException` or `AnthropicIOException`, rather than adding types or throwing BCL exceptions (those of .NET's base class library) for SDK conditions. It keeps the original exception as `InnerException`. It leaves HTTP-status mapping to `AnthropicExceptionFactory`, which already picks the concrete subclass by status. Her review asks the author to replace the new class with an existing type, to pass the caught exception along as `InnerException`, and to delete the switch in favor of `AnthropicExceptionFactory`.